**Login prompts that keep returning after you leave a gateway**

You stopped routing Claude Code through your organization's LLM gateway (its proxy to the model provider) and took the gateway configuration out, but Claude Code now asks you to log in again and again. It is tempting to suspect the gateway, since that was the last thing to change. In most cases the gateway isn't to blame: the problem usually lies in credential storage, so treat it as an authentication error.